A product manager for a sales-training tool is writing up which permissions the company's app must request in order to hear, see and read what happens in a live Zoom meeting. The app is a Zoom General App that uses Realtime Media Streams (RTMS), and its permissions are called scopes. For meetings, the `zoom-rtms` skill in the partner-built Zoom plugin lists four:

- `meeting:read:meeting_audio`
- `meeting:read:meeting_video`
- `meeting:read:meeting_transcript`
- `meeting:read:meeting_chat`

Each name ends with a media type: audio, video, transcript or chat. To add them, a developer opens the app at marketplace.zoom.us, goes to Scopes -> Add Scopes and searches "rtms". The product manager's tool handles meetings only, so these four complete her list. A matching set of `webinar:read:` scopes, such as `webinar:read:webinar_audio`, applies only if the app uses webinars.